A pet-care advice app on the Claude API still uses the test set written at launch. Scores are near the ceiling, yet users keep reporting mistakes that no test covers, and the model that grades answers seems more lenient than the team's own reviewers.

The remedy is to treat the eval as a living suite, with three kinds of upkeep. New production failure modes become cases, so each type of reported mistake gets added to the set. Saturated items, the ones that no longer separate systems because they are routinely passed, are hardened. The judge, meaning the model that grades outputs, is re-calibrated when it drifts.

This practice is worth suggesting regardless of what an eval audit finds, including when the audit is clean. The team starts by turning recent user reports into cases and rewriting the easiest items to be harder.